**Q: I set Claude Code to allow only our organization's mods, but my test machine's log says a mod I installed myself "loaded". Did the policy fail?**

Not necessarily. That line appears even when the policy works. A mod is a plugin that runs code inside Claude Code, and the log reports a user-installed mod's hooks module as `loaded` before the built-in guard, Claude Code's own policy mod, refuses it. Start a session and read the debug log:

```bash
claude --debug
```

With `allowManagedModsOnly` in force, a later line for the user-installed mod reads:

```text
refused by cc-plugin-sec-default: mods are limited to your organization's by policy (allowManagedModsOnly)
```

That refusal is the line to look for. Check your organization's mod in the same log: when it is listed in `prependPlugins`, its `hooks module` line has `tier prepend`.